**Is there a Claude course for scientists, and how much time does it take? I'd like something I can put on my training record.**

Yes, Claude Academy offers AI Fluency for Scientists, which is currently in beta. It is a structured program that teaches you how to approach your work in an AI-fluent way. The course has 40 lessons and takes about 3 hours in total. One point matters for your training record: the course does not award a completion badge. If a badge is what you need, this course will not give you one, although the lessons themselves are still there to work through.